**Q: I keep hearing that Anthropic got Claude to about 95% accuracy on analytics questions. What did they actually build to get there?**

Anthropic's data team credited three primary artifacts for the roughly 95% accuracy it reported on data analytics questions. The first was a governed semantic layer. The second was a set of skill files, which are markdown instructions Claude can reference, encoding the team's analytical conventions. The third was an evaluation suite to measure performance. That work was described in an earlier post centered on Claude Code, the primary development surface for Anthropic's data scientists and data engineers, and the team recapped it in an August 13, 2026 article about bringing the same foundation to Slack through Claude Tag.